Maintenance reports at a wind-farm operator are composed by Claude and filed through a `file_report` tool. The service currently reaches Claude through Amazon Bedrock (bedrock-runtime), and a move to Claude Platform on AWS is under discussion. Technicians complain that nothing shows until a long report is complete, yet the developer hesitates to build a live view that a migration might break.

Fine-grained tool streaming is safe to adopt here. With the Messages API it works for all models on Amazon Bedrock, on Amazon Bedrock (bedrock-runtime) and on Claude Platform on AWS. It delivers tool input as Claude generates it, with no buffering or JSON validation on the server, which shortens the time to the first fragment of a large parameter.

The developer sets `eager_input_streaming` to `true` on `file_report`, turns on streaming, joins the `partial_json` strings from `input_json_delta` events, and parses at `content_block_stop`, catching invalid or incomplete JSON.